A game studio prototyped a puzzle hint engine directly on the Claude API, relying on Claude reasoning before it answers. The studio's titles run on different clouds, and the lead engineer asks whether the engine can follow them without depending on a preview feature.

The capability is thinking, and it has stable status on every one of these platforms:

- Claude API
- Amazon Bedrock
- Amazon Bedrock (bedrock-runtime)
- Claude Platform on AWS
- Claude Models on Google Cloud (Anthropic managed)
- Claude Models on Google Cloud (Google managed)
- Microsoft Foundry

Thinking is also eligible for ZDR (zero data retention), with restrictions that apply to Covered Models. Two streaming extras carry a different status: thinking titles and the estimated token count are in beta.